**One call in the morning, then everyone reads the saved result?**

*Our idea: trigger Security posture once through the Compliance API at the start of the day, so that three internal tools calling later all get that same result back. Will that work?*

It won't, because a call to `GET /v1/compliance/organizations/{organization_id}/security_posture` stores no result. The morning call leaves nothing behind for later calls to retrieve. Each tool's request evaluates every control again and gets its own `evaluated_at`, the time of that evaluation, so the three tools can see different results. For a single shared view, make one request, save the response in your own system, and have the tools read that copy.